**Example federation rule for a Kubernetes workload calling the Claude API?**

In Workload Identity Federation (WIF), the rule matches two things in the pod's projected service account token: the `sub` claim and the audience you set on the projection. It targets an Anthropic service account.

```json
{
  "name": "onprem-inference",
  "issuer_id": "fdis_...",
  "match": {
    "subject_prefix": "system:serviceaccount:inference:inference-worker",
    "audience": "https://api.anthropic.com"
  },
  "target": {
    "type": "service_account",
    "service_account_id": "svac_..."
  },
  "workspace_id": "wrkspc_...",
  "oauth_scope": "workspace:developer",
  "token_lifetime_seconds": 3600
}
```

This example accepts tokens for the `inference-worker` service account in the `inference` namespace, from the federation issuer identified by `fdis_...`. Once the rule exists, copy its `fdrl_...` ID into the pod's `ANTHROPIC_FEDERATION_RULE_ID` environment variable.